**Confirming a Claude Tag environment change**

An environment, the sandbox configuration (setup script, environment variables, network access level) chosen for Claude Tag sessions in Slack, is fixed for a thread when the thread starts. Threads already underway keep the environment they started on. To confirm a change, start a fresh thread in the channel and ask Claude to use what was added, for example by running the tool that the setup script installed.